The `contact-center` skill appears in two common use cases of `zoom-general`, the cross-product reference skill of the partner-built Zoom plugin in Anthropic's knowledge-work-plugins repository. Contact Center App Lifecycle and Context Switching builds Zoom Contact Center apps that handle engagement events and multi-engagement state, pairing `contact-center` with `zoom-apps-sdk`. Virtual Agent Campaign Web and Mobile Wrapper delivers one campaign-driven bot flow across web and native mobile wrappers, pairing it with `virtual-agent`.